**Argo CD user: what must be in place before I replace a setup-created tunnel CA?**

*Claude Enterprise MCP tunnel. Which values matter, and how does the setup token get in?*

Check three things in the Argo CD Application (or in `values.yaml` on Helm): `tunnel.domain` is set, `setup.skip` isn't `true`, and `certificates` has only `setupTokenSecret`, naming the `tunnel-setup` Secret. Correct any value that differs. Then recreate that Secret with the setup token from an Owner, pasted at a silent prompt:

```bash
kubectl -n mcp-tunnel delete secret tunnel-setup --ignore-not-found
(
  printf 'Setup token: '; read -rs TOKEN; echo
  [ -n "$TOKEN" ] && printf %s "$TOKEN" |
    kubectl -n mcp-tunnel create secret generic tunnel-setup \
      --from-file=setup-token=/dev/stdin
)
```

Success prints `secret/tunnel-setup created`. Use your install's name if it isn't `mcp-tunnel`.